To keep requests small, a furniture restoration chat deletes the oldest photo from the history each time a user uploads a new one. Reuse of the earlier conversation then disappears on exactly those turns.

Prompt caching on the Claude API does handle pictures: an image sent as a content block in a user turn of `messages.content` can be cached, automatically or by marking it with `cache_control`. However, adding or removing an image anywhere in the prompt invalidates the messages cache, the stored part of the request that covers the conversation. Both the upload and the deletion count as such changes. The other two cache levels, for tool definitions and for the system prompt, stay valid. The developer should expect a messages cache miss on any turn that changes the set of images and avoid pruning photos on turns that have no upload.